**How to combine deadline, logging and truncation in one Python function for Claude's bash tool**

With the Claude API bash tool (`bash_20250124`), your code runs the commands that Claude requests. This recipe assumes `session` wraps a persistent bash process: `execute_command(command)` returns output, `restart()` replaces the shell, and `process` was started with `start_new_session=True` so that it has its own process group.

```python
import concurrent.futures
import logging
import os
import signal

logging.basicConfig(level=logging.INFO, format="%(asctime)s %(message)s")


def execute_with_timeout(session, command, timeout=30):
    with concurrent.futures.ThreadPoolExecutor(max_workers=1) as pool:
        future = pool.submit(session.execute_command, command)
        try:
            return future.result(timeout=timeout)
        except concurrent.futures.TimeoutError:
            os.killpg(session.process.pid, signal.SIGKILL)
            session.restart()
            return f"Error: command did not finish within {timeout} seconds"


def truncate_output(output, max_lines=100):
    lines = output.split("\n")
    if len(lines) > max_lines:
        truncated = "\n".join(lines[:max_lines])
        return f"{truncated}\n\n... Output truncated ({len(lines)} total lines) ..."
    return output


def run(session, command):
    logging.info("command=%r", command)
    output = execute_with_timeout(session, command)
    logging.info("output=%r", output[:200])
    return truncate_output(output)
```

**Step 1: bound the time.** A single worker thread runs the command while the caller waits up to 30 seconds by default. On `TimeoutError`, `os.killpg` sends `SIGKILL` to the whole group, meaning the shell and every process the command spawned. Return the resulting message in a `tool_result` with `is_error` set to `true`.

**Step 2: log around execution.** The command is recorded first, and 200 characters of output afterward. Python sends these records to `stderr` unless told otherwise, so direct them to a file or your logging pipeline if they need to survive.

**Step 3: bound the size.** Output of up to 100 lines passes through untouched. Anything longer keeps its first 100 lines and gains a note with the total count, which prevents token limit issues when the text returns to Claude.